A platform engineer runs several agent sessions that pass notes to one another. Sometimes a note seems to vanish: the receiving session's rules turn it away, no progress events follow, and her coordinator waits until a home-made timer gives up.

The Claude Agent SDK for TypeScript has an explicit signal for this case. Version 0.3.238 added the `command_lifecycle` state `refused`. It is reported when a cross-session peer message, meaning a message from another session, is declined by the session's receive-side policy. Before that version, such a message produced no lifecycle frames at all, which explains the silence she saw.

`refused` is a terminal state. Her coordinator can treat it as the end of that message's lifecycle, record that the policy declined it, and stop relying on the timer once it runs on 0.3.238 or later.